**Q: First week as a study coordinator, and everyone says "source documents." What counts as one in Anthropic's clinical-trial-protocol skill, and what makes one acceptable?**

The clinical-trial-protocol skill in the anthropics/healthcare repository defines source documents as original records of clinical findings, observations or activities. Its examples are medical records, progress notes, lab reports, imaging reports, ECG printouts, device interrogation reports and study-specific worksheets.

Section 10.9 sets six requirements. A source document must be contemporaneous (recorded at the time of the event), original (the first recording of the information), accurate and complete, and legible. It must also be attributable, meaning signed and dated by the person performing or recording the procedure, and traceable to the participant through the subject ID.